**Letting the Python SDK execute custom tools for a Managed Agents session**

Handling custom tools by hand in Claude Managed Agents means running each allowed call, returning a `user.custom_tool_result` event, and reopening the connection when it drops. A developer who prefers not to write those parts can hand execution, result delivery and reconnection to the SDK. The beta helper for this is the session tool runner, built with `client.beta.sessions.events.tool_runner` and driven by `until_done()`.

```python
runner = client.beta.sessions.events.tool_runner(session.id, tools=[run_tests], max_idle=None)
# inside an asyncio.TaskGroup named group:
running = group.create_task(runner.until_done())
```